**How do I let Claude Desktop users run Opus 5 in fast mode while leaving Sonnet 5 without it? A config sample would help.**

Mark only the Claude Opus 5 entry in `inferenceModels`. This works in Claude Desktop on third-party (3P) 20.10192.0 or later:

```json
{
  "inferenceModels": [
    { "name": "claude-opus-5", "supportsFastMode": true },
    "claude-sonnet-5"
  ]
}
```

The Opus entry is an object so that it can carry `supportsFastMode`, and the Sonnet entry stays a plain ID string, so it isn't marked. Users can then turn on fast mode for Claude Opus 5 in Code sessions, which gives faster answers at the same quality for more per token. Your provider must offer fast mode for the model. Because `claude-opus-5` is listed first here, it is also the default model.